**Q: I've written plenty of shell scripts, and the packaging step in cowork-plugin-customizer looks roundabout. Why build the archive in `/tmp/` and copy it, instead of zipping straight to outputs?**

The cowork-plugin-customizer skill, from Anthropic's knowledge-work-plugins repository, gives two reasons: writing directly to the outputs folder may fail due to permissions, and it may leave behind temporary files. The skill therefore marks it as important that Claude always create the `.plugin` zip of the customized plugin in `/tmp/` first and copy it to the outputs folder afterward. The packaging command follows that order:

```bash
cd /path/to/plugin && zip -r /tmp/plugin-name.plugin . -x "setup/*" && cp /tmp/plugin-name.plugin /path/to/outputs/plugin-name.plugin
```